**How do an embedding host's settings interact with managed-only permission rules?**

*Our app embeds Claude Code and passes parent settings. The machines have `allowManagedPermissionRulesOnly` on. Which of the host's rules survive? I wanted to exempt a path with a `!` pattern.*

When parent settings from an embedding host apply, Claude Code counts them as part of the managed tier, with some filtering. The host's `allow` rules and its `additionalDirectories` are dropped. Its `deny` and `ask` rules are kept, with one exception: `Read` and `Edit` rules whose pattern begins with `!` are not.

So the exemption you planned won't work. A host has no way to carve paths out of the managed rules using a `!` rule, and that holds whether `allowManagedPermissionRulesOnly` is set or not.